# Questions and Answers: Can Claude Set Reminders?

**Can Claude create a reminder with no tools at all?**

No. As the Claude Academy course "Claude with Google Cloud's Vertex AI" explains, Claude has no built-in means of setting a reminder. The course says this of Claude generally and names no model version. Even a correctly calculated date leads nowhere until a custom tool, a capability that the developer builds for Claude to call, creates the reminder.

**Is a very simple request an exception?**

It is not. Take "set a reminder for 24 hours from now." Without knowing the current time, Claude cannot determine what moment that phrase refers to. It also has nothing with which to create the reminder, so the request is problematic on both counts.

**Where can a developer practice solving this?**

The tool use project in that same course is built around reminders for future dates. Its goal is a conversation in which the user says, "Set a reminder for my doctor's appointment. It's a week from Thursday," and Claude answers, "OK, I will remind you."

**What has to be added to make that reply possible?**

The project supplies three custom tools. One gets the current date and time, another adds a duration to a date and time, and the last sets a reminder.

**What can Claude do once it has them?**

It can handle reminder requests phrased in everyday language, such as the doctor's appointment above, and convert them into real scheduled notifications.